Three kinds of problem make a poor value for an Agent Skill's `name` field. The first is vagueness, seen in `utils`, `tools` and `helper`. The second is being too generic, seen in `files`, `data` and `documents`. The third is including one of the reserved words `anthropic` or `claude`, which the field does not permit and which rules out `anthropic-helper` and `claude-tools`. Authors of Skills for Claude should steer clear of all three groups when choosing a name.